The retirement of Claude Sonnet 4.5 (`claude-sonnet-4-5-20250929`) on November 30, 2026 covered the platforms that Anthropic operates. That group consists of the Claude API, Claude Platform on AWS, Claude Models on Google Cloud (Anthropic managed) and Microsoft Foundry. Amazon Bedrock is operated by a partner and sets its own schedule, and there the model remained available on `bedrock-runtime` as a deprecated model. Deprecated status means still functional but no longer recommended, and such models are likely to be less reliable than active ones.